When you want your deployment to pull MCP tunnel images from a registry you run yourself, verification comes before any copying, and it happens at the public addresses. The verified release then moves over by digest, which calls for a digest-preserving tool; `crane copy` is one example. Only after that do you switch the deployment to the copied images. Every later upgrade needs its new images copied ahead of time. This sequence is the private registry procedure for the MCP tunnel stack in Claude Enterprise.